**Q: We have only a few hundred tools, but their schemas are enormous, and Claude's API returned `available_tools_limit_exceeded`. Isn't that error about tool counts?**

It covers size as well. In the Messages API beta that defines tools in `role: "system"` messages (header `inline-tools-2026-09-15`), a request returns a 400 error with `error.details.error_code` set to `available_tools_limit_exceeded` in two size-related cases:

- The tool definitions sent after the first user message that are still available after any message total more than 4 MB (4,194,304 bytes).
- The rendered tool text is larger than 4 MB (4,194,304 bytes).

The count limits that share this code are much higher than your total: more than 10,000 deferred tools, or more than 10,000 tools defined after the first user message, available after any message.